A podcast-editing service sends a "Sorry to see you go" email whenever it fails to renew a user's Claude account login. Several puzzled replies come back from people who never disconnected anything.

The service uses Sign in with Claude (beta on Claude Platform) and reads every `invalid_grant` refresh error as an unlink. That error has several causes. An expired refresh token gets it. So does a replaced one: a later sign-in with offline access, the permission that lets an app keep its access, ends the earlier tokens. Clicking **Log out of all devices** on claude.ai can also produce it, as can an actual unlink.

The error therefore doesn't prove that the user left. The service should drop the farewell email, treat the user as signed out, and send them to sign in again with offline access. It should also store only each user's newest refresh token.